**Lecture notes: which products appear in the remote session family**

A session, in the Compliance API, is one conversation with Claude, and its transcript is the sequence of user prompts, assistant responses, and tool calls and results. Remote sessions are the ones returned by the cloud-side endpoints, which only Claude Enterprise organizations can use. Coverage of some products is in beta.

Cowork sessions that a user starts on claude.ai web or mobile run in Anthropic-managed cloud environments, and so do Claude Tag sessions started in Slack. Claude Tag can also run on a self-hosted runner pool, and those sessions come back through the same remote endpoints.

The work is split across two calls. `GET /v1/compliance/apps/sessions/remote` gives metadata only, while `GET /v1/compliance/apps/sessions/remote/{session_id}/messages` gives one session's transcript. Each call needs a Compliance Access Key with the `read:compliance_user_data` scope, and each draws on two allowances: the shared Compliance API rate limit and a second request budget specific to these two endpoints.

The `product_surface` field names the product that created a listed session, and it can be `null`.

| Value | What it covers |
| --- | --- |
| `cowork_remote` | Cowork in the cloud: web or mobile sessions, cloud runs of scheduled tasks, and sessions that a chat in the unified Claude experience continues in |
| `claude_tag` | Claude Tag sessions started in Slack |
| `claude_projects` | Sessions in the new projects experience |

Project membership is a separate field, `claude_project_id`. A claude.ai project ID begins with `claude_proj_`, and a project in the new projects experience begins with `chan_`. A `null` there has two possible causes: the session belongs to no project, or it remained after its project in the new projects experience was deleted.